Switching `tool_choice` from `auto` or `none` to `any` or `tool` raises the token overhead of a Claude API request that provides tools. On Claude Opus 5 and Claude Haiku 5.5 the count goes from 286 to 406 tokens. Claude Opus 4.8 moves from 290 to 410, Claude Sonnet 5 from 354 to 474, and Claude Opus 4.7 from 675 to 804. Each pair gives the two sizes of the tool use system prompt, which the API adds automatically to enable tool use.